**Which oversight setting should a team use?**

Two colleagues at a game studio disagree about Claude Code. Lena approves every action by hand, while Kofi lets Claude run mostly on its own, and each suspects the other is doing it wrong. Their lead asks which setting is the correct one.

Neither is mistaken. Claude Code's permission modes decide how much oversight a person keeps, and no choice among them is right or wrong; it comes down to comfort. Manual mode asks before each file edit or command. Auto-accept mode approves edits and common filesystem commands like `mkdir`, `mv`, and `rm`, but asks about other commands. Auto mode drops routine prompts while a background safety check screens most actions. Lena and Kofi can each press Shift + Tab to cycle to the mode that suits them.